**Avoiding a backlog of unread digests after time off**

A Friday digest and a Monday follow-up sweep would otherwise keep posting to your personal Slack channel through a week away, leaving a stack of messages nobody has read. Both are routines, meaning scheduled work, and they belong to that channel. Asking Claude Tag (Claude in Slack) to pause the channel's scheduled posts before you leave prevents the backlog. The pause covers that channel's own routines.